A developer at a small hotel group has been asked to build an assistant that helps front-office managers run their properties, and she wants guidance to appear in Claude Code while she works. The commerce-builder plugin, from the GitHub repository anthropics/commerce-agents, has a skill for this called `commerce-merchant-operations`. It describes the reference merchant agent: its flows, staged changes and host approval, metrics from tool results, the analysis delegate, store memory, components and marketplace rules. The skill is meant to load when someone is building or reviewing an agent for the operators of a store, property, subscriber base or venue, so a hotel project fits. Skills in the plugin load when a conversation matches their description. She installs it with:

```bash
claude plugin marketplace add anthropics/commerce-agents
claude plugin install commerce-builder@claude-commerce-agents
```